Gareth restores vintage bicycles, and some weeks he has nothing recorded that could fill part of a growth report. He has seen dashboards full of blank boxes and wonders whether Claude's report will have titles with nothing under them.

The growth-pulse skill in Anthropic's Small Business plugin rules that out. Its output template gives Claude two short instructions: "Omit any section with no data. Never print an empty header." The one-page report has headed parts such as "The numbers", "What's working", "What isn't" and "Do these three things", and a part with no data behind it is left out entirely, header included. A separate rule covers gaps caused by an unavailable data source: the template tells Claude to name that source at the bottom rather than drop the content without a word.